**Reusing a schema class when moving work into a batch**

*I defined an `Invoice` class as a `BaseModel` in the Claude API Ruby SDK and want to process invoices through a Message Batch now. My guess is that I drop the class straight into each request's `params`. Correct?*

That won't work. The `params` of a batch request don't take a `BaseModel` class, and they don't take a `BaseTool` class either. Everything there has to be passed as hashes.

You can still keep the class as the place where the schema is defined. Call `.to_json_schema` on it to get its schema:

```ruby
schema = Invoice.to_json_schema
```

Then put that schema into the hash you build for `params`, in place of the class itself. The same approach applies when the class is a `BaseTool`.